# Troubleshooting: a Get Federation Rule call on the Claude API does not work

**Symptom.** A request to `GET /v1/organizations/federation_rules/{federation_rule_id}`, the Claude API endpoint that reads one workload identity federation rule, does not return the rule.

**Check 1: Is the credential an Admin API key?** Admin API keys are not accepted by this endpoint. It takes an OAuth access token, so an Admin API key has to be replaced with one.

**Check 2: Does the OAuth token have the `org:admin` scope?** An OAuth access token is only sufficient when it carries `org:admin`. Either of two origins can supply it:

- the login command `ant auth login --scope org:admin`
- a workload identity federation rule

The token is sent as a bearer credential in the `Authorization` header.

**Check 3: Is the ID in the path a federation rule ID?** The path ends in `federation_rule_id`, a string and the endpoint's only path parameter. A rule's ID starts with `fdrl_`, for example `fdrl_01SDCCSbTxrXDpWc1phhtcfK`. A value such as `prod-deploy-pipeline` belongs in a rule's `name` field and is not its ID. A value that starts with `svac_` identifies a service account, which is a rule's target and not the rule itself.

**What to rule out: a missing version header.** The `anthropic-version` header is optional on Get Federation Rule, so a request is not required to include it. To send it, the header can be written as follows:

```bash
-H 'anthropic-version: 2026-10-21'
```